Each `mcp_servers:` entry passed to `client.beta.agents.create` in the Ruby SDK is a hash with three keys. `type` is `"url"`, `name` labels the server, and `url` gives its address. The hash below declares the GitHub MCP server for an agent in Claude Managed Agents (beta). Authentication is left out of it, since credentials belong in a vault, the credential store that a session attaches with `vault_ids:`.

```ruby
{type: "url", name: "github", url: "https://api.githubcopilot.com/mcp/"}
```